**Decision guide: which use of the Binder Gauntlet PD-L1 sample fits**

The binder-gauntlet skill in anthropics/life-sciences provides a public sample built on the IgV domain of human PD-L1. The sample has two intended uses, and some purposes it does not serve.

**If you are running the guide for the first time,** do the full run. Put `target/`, `controls/` and your `TOOLS.md` (your description of how Claude calls each tool on your machine) in the working folder. Do not copy `ground-truth.yaml`, the answer key; its place is in the repository. Work through section 7 of the guide, then use `ground-truth.yaml` and `rubric.md` to score what came out.

**If you only want to calibrate the screen,** the check applied to candidate designs, skip the design work. Send the reference panel of control sequences through your screen and nothing else, as described in `rubric.md` Part 3. Expect about one GPU-hour.

**If you want evidence that your setup works,** a pass supplies it. According to the sample README, passing proves your tools, your `TOOLS.md` and your reading of the rubric.

**If you want to predict accuracy on another target,** neither use will give you that; the README says a pass is not an accuracy estimate for anything else. Four kinds of target lie outside the sample:

- a multi-domain or flexible target;
- a target with no complex structure from which to argue a binding site;
- a membrane-proximal or glycan-shielded face;
- a target that the structure predictors have rarely seen.

The README calls all of these harder and says that most real targets are at least one of them.